The QuickDesign skill gives Claude two starting rules for `nano-banana-2` edits destined for UGC (user-generated content) videos. By default, the prompt begins with `Edit @Image1: ...`, where `@Image1` is the user's avatar photo, and not with `Compose ...`. A setting check follows: if the video segment takes place in the same setting as the avatar, the prompt should leave out scene tokens, the descriptive words about walls, plants or light, and trust the reference image.